**Where to start on an agent whose reasoning outlasts a single turn**

Agents often make several tool calls, and a later turn can depend on what was worked out in an earlier one. Claude Platform covers this need by pairing tool use with thinking, Claude's reasoning before an answer, so that reasoning happens between the calls and carries over from turn to turn. Editing or reordering a thinking block along the way, or dropping one from a run of blocks, produces a 400 `invalid_request_error`. For a worked version built around a small inventory agent, Anthropic publishes "Build an agent that thinks across tool calls".